**We're a Claude Enterprise shop and our developers are claude.ai users. I've always thought an Admin API key was the way to report on their Claude Code activity. Is it?**

Not for those users. In a Claude Enterprise organization, the Claude Code activity of claude.ai users comes from a separate API, the Claude Enterprise Analytics API. It authenticates with an Analytics API key, which is a different key type from an Admin API key.

The similarly named Claude Code Analytics API (`/v1/organizations/usage_report/claude_code`) is the one that belongs to the Admin API and takes Admin API credentials. Its records cover only usage authenticated against your Claude Console organization. For your claude.ai users, plan on the Claude Enterprise Analytics API and an Analytics API key.